**What is this `req_…` string our app logs?**

*New on the team. Each Claude call prints something like `req_018EeWyXxfu5pfWkrYcMdjWG`. Does our code generate that?*

It doesn't. That string is a request ID, and it originates with the Claude API, which sends it in the `request-id` response header. The Anthropic TypeScript SDK copies the header's value into the `_request_id` property of the top-level object that most methods return:

```typescript
const message = await client.messages.create({
  max_tokens: 1024,
  messages: [{ role: "user", content: "Hello, Claude" }],
  model: "claude-opus-5-6"
});
console.log(message._request_id);
```

Leave the log line in. When you report a request to Anthropic, this ID is the value to include.